Iframe sandboxing is one of the security mitigations in MCP Apps, the Model Context Protocol (MCP) extension through which servers deliver interactive interfaces to hosts. Under it, all UI content runs in sandboxed iframes with restricted permissions. SEP-1865, created on 2025-11-21, proposed it because hosting interactive UI content from potentially untrusted MCP servers requires careful security consideration, and the proposal made the sandboxing mandatory. SEP-1865 has Final status and does not show changes made to the protocol afterward.